"Exempt the tunnel client" and "Inspect all connections" are the two choices that a Claude Enterprise MCP tunnel offers when the network's forward proxy intercepts TLS. They differ in which tunnel tokens the proxy can read. The first lets it see only the setup component's requests and the setup token. The second exposes the connect token as well as the setup token, so pick it only when you trust the forward proxy with both.